Two files appear in `dist/` when the Anthropic SDK for Python is built from source: a `.tar.gz` archive of source files and a `.whl` wheel meant for efficient installation. The wheel is the one passed to `pip`:

```sh
$ pip install ./path-to-wheel-file.whl
```

To produce both files from the anthropic-sdk-python repository, a developer runs a single command, either `uv build` or `python -m build`.